People who keep data and analytics in a Qlik Cloud tenant and want to work with that material through Claude have a Claude Marketplace entry for the purpose. The connection is described as a way to use trusted, governed data, and its tagline reads "Unlock the power of your trusted data from Qlik." The entry is simply named Qlik, and its address is claude.com/marketplace/plugins/qlik.